Imagine a billing MCP server and a shipping MCP server that each publish `get_status`, with both meant for one Claude Managed Agents (beta) agent through a self-hosted sandbox worker. Declaring both unchanged would repeat a name, and an agent's custom tools must all be named differently. The servers can stay as they are. The agent is given a distinct name such as `billing_get_status`, and the code behind that name invokes `get_status` on the billing server. That code is a wrapper you define yourself under a prefixed name.